**Testing an idea for a Claude skill**

Three questions help a scientist judge whether a job suits a skill, the written instructions Claude opens for a matching task. Do you need the job done often? Does it lean on things an AI does well, like reading, sorting, reshaping or drafting? Can you check that the output is correct? An idea that passes all three is useful, a good use of what AI can do, and verifiable. Claude Academy's AI Fluency for Scientists (beta) course calls such a skill well scoped.